**`programs.efs` and its empty value in each SDK**

`programs.efs` (`Programs.Efs` in C# and Go) is the Enterprise Frontier Safeguards (EFS) status on a Claude Platform user profile. It is `null` in two situations: the organization isn't set up for programs, or the customer isn't marked as eligible. Python and Rust show `None`, Ruby shows `nil`, and Java shows `Optional.empty()`. None of these values says whether Anthropic declined the user profile. A decline on a marked user profile normally reads `rejected`.